A freelance translator receives a long contract as a Word document attached to an email, and she wants a summary of its terms without first saving the file to her laptop and uploading it somewhere else. Claude's Gmail connector, the link between a person's Gmail account and Claude, handles this. Through it, Claude can download a file attached to one of her emails, such as a PDF or an Office file, and then read it or work with it. With Gmail connected on the Connectors page, and code execution and file creation turned on if she is using chat, she asks Claude about the attachment.

Two limits apply. Opening attachments isn't available in every organization, and it also isn't available when an organization sets reading email to need approval or blocks it.